A cycling-team analytics dashboard shows the same "something went wrong" banner whenever saving a file fails, and support cannot tell users what happened. The dashboard fetches content from Claude's Files API with `GET /v1/files/{file_id}/content`.

The HTTP status code separates two causes. A 400 error comes back when the request targets a file the developer uploaded, such as a rider's raw power data. Only files created by skills or the code execution tool are downloadable, and their metadata shows `"downloadable": true`. A 404 error comes back when the file has reached its `expires_at`, the timestamp at which a file given an expiration stops being retrievable.

With that split, the banner can say "source uploads can't be downloaded" for the 400 case. For a 404, the developer can read `GET /v1/files/{file_id}`, which stays available for up to 30 days after expiry, and check whether `expires_at` has passed.